Lena staffs the help desk at an agency running Claude for Government. After an app update, a records specialist calls to say the training handout mentions a feature for handing Claude longer research and drafting jobs, but he can't find the handout's name for it anywhere in his app. He assumes it was removed.

The name differs by version. What the Claude for Government documentation and the admin portal's **Config** page call Cowork, Claude Desktop 19.28495.0 or later calls tasks. Lena checks his Claude Desktop version, and if it is 19.28495.0 or later she tells him to look for tasks.

The mapping matters in the other direction too. An administrator who wants to control tasks for members looks on the **Config** page under **Product availability** for **Cowork in Claude Desktop**, which is on by default.